**Recipe: pruning stale notes from a Managed Agents memory store in Python**

An agent built on Claude Managed Agents writes scratch notes under `/scratch/` in its memory store, a persistent set of small text files shared across sessions. A host-side job clears them out. Memory stores are in public beta under the `agent-memory-2026-07-22` header. The SDK adds that header itself, and adding `managed-agents-2026-04-01` to the same call returns a 400.

**Step 1: list and delete.** A delete needs two identifiers, the memory's `mem_...` ID and the store's ID. Adding `expected_content_sha256` makes the delete conditional on the content hash, which suits a job that reads first and removes afterwards while other writers may be active.

```python
for m in client.beta.memory_stores.memories.list(store.id, path_prefix="/scratch/"):
    if m.type == "memory":
        client.beta.memory_stores.memories.delete(
            m.id,
            memory_store_id=store.id,
            expected_content_sha256=m.content_sha256,
        )
```

Without that argument, the plain form is `client.beta.memory_stores.memories.delete(mem.id, memory_store_id=store.id)`.

**Step 2: check the record.** Removal leaves a trace. Each `memories.delete` writes an immutable memory version (`memver_...`) whose `operation` is `"deleted"`, the counterpart of the `"created"` version written when `memories.create` adds a file at a new path.

```python
for v in client.beta.memory_stores.memory_versions.list(store.id, operation="deleted"):
    print(v.id)
```

**Watch the argument order.** The two calls place the store differently. `memory_versions.list` wants the store ID as its first positional argument. `memories.delete` wants the memory ID in that position and takes the store through the `memory_store_id=` keyword, and `memory_versions.retrieve` and `memory_versions.redact` follow the same pattern with a version ID.